**How do I make sure only people from our organization can log in to Claude Duet on company Macs? And does it take effect right away?**

Use the `forceLoginOrgUUID` key in a configuration profile for Claude Duet for Mac, deployed for the preference domain `com.anthropic.aibo.macOS`. With that key set, only users in the organizations you list can sign in. The change isn't immediate, because sign-in limits apply the next time the app opens. If you're testing on a Mac where Claude Duet is already running, quit it and open it again before checking. The value of `forceLoginOrgUUID` counts only when the profile enforces it.